**`contents` entries from `readMcpResource()`**

Each entry in `contents`, the array that the TypeScript Agent SDK's `readMcpResource()` returns (v0.3.280 or later), is one content item from the MCP server. Any `_meta` key under the `com.anthropic/` prefix is removed, because that prefix is reserved for Claude Code. For a binary item, `blob` holds base64 data. An MCP Apps server places the resource's `ui.csp` and `ui.permissions` in the entry's `_meta`. These contents are untrusted third-party HTML and should be rendered in a sandbox.